**A teammate asked me to test her idea for cutting latency in our Claude API agent. I suspect the time goes somewhere else entirely. Should I talk her out of it?**

Try her idea first. A proposed change can certainly miss the place where the time is spent, but a suspicion doesn't establish that. A measured number does, so if the time sits somewhere her change can't reach, show it with one.

Time the current setup and her version in the same run, on the same tasks and from the same client. Don't compare against an earlier figure, since latency varies with traffic load and time of day. Run the current setup twice on your eval to see the noise. A difference inside that gap is reported as "can't tell", which is different from "no change".